**What mistakes is Claude told to watch for in the product-legal onboarding interview?**

The `cold-start-interview` skill in the product-legal plugin of Anthropic's claude-for-legal repository lists three failure modes. This skill is the setup interview that learns a company's risk calibration, meaning what blocks a launch there and what ships.

1. Inventing a review framework that the team doesn't use. Ad hoc reviewing should be recorded as ad hoc.
2. Mistaking "we've never blocked this" for "this is fine." The team may simply never have hit the issue.
3. Reading PRDs (product requirements documents) instead of launch review docs. The review doc is the one that shows what the lawyer worried about.